Darnell has inherited a warehouse inventory dashboard from a colleague who left. It is running on his machine, but he doesn't know what its buttons and fields are called in the code, so he can't tell a test script what to click.

For a dynamic app whose server is already up, the webapp-testing skill in Anthropic's anthropics/skills repository gives Claude a Playwright pattern named reconnaissance-then-action. It has four steps:

1. Navigate to the page and wait for `networkidle`, so that the JavaScript has executed.
2. Take a screenshot or inspect the DOM, the page's element structure.
3. Identify selectors, the patterns that locate elements, from the rendered state.
4. Execute actions with the discovered selectors.

Because the selectors come from the page as rendered, Darnell doesn't need to supply element names in advance.